# Worked example: tracing a Zoom meeting result back to its origin

Suppose a developer has followed the example AI pipeline architecture in the AI Integration guide of the Zoom plugin, a partner-built Claude plugin in Anthropic's knowledge-work-plugins repository. She sees meeting results on a dashboard and wants to know how they arrived. Reading the architecture from the end to the beginning takes three steps.

**Step 1: What feeds the dashboard?** Storage or a dashboard is the last stage of the example. It receives its data from the Results Aggregator, the component that gathers transcripts, sentiment and action items.

**Step 2: What feeds the Results Aggregator?** Three processing stages deliver output to it, and each one works on a different input:

| Processing stage | Service named in the example | Input |
|---|---|---|
| Speech-to-text | Deepgram | Audio stream |
| Face/OCR (optical character recognition) detection | None named | Video stream |
| NLP (natural language processing) pipeline | OpenAI GPT | Transcript stream |

**Step 3: Where do the inputs come from?** The audio, video and transcript streams all branch from the same place, an RTMS (real-time media streams) WebSocket connection. The example has no other entry point.

The guide's transcription code shows a hand-off like the one in the table's first row. It creates a live Deepgram transcriber and forwards each audio chunk from the RTMS client to it:

```javascript
const deepgram = new Deepgram(DEEPGRAM_KEY);
const transcriber = deepgram.transcription.live({
  punctuate: true,
  interim_results: true,
  language: 'en-US'
});

rtmsClient.on('audio', (audioChunk) => {
  transcriber.send(audioChunk);
});
```

For the audio branch, the developer's full trace runs from the RTMS WebSocket to the audio stream, then to Deepgram speech-to-text, the Results Aggregator, and finally storage or the dashboard.